**You have an AWS, Google Cloud, or Azure credential. How does the server get it?**

The answer follows from how your self-hosted Claude Managed Agents server is installed. In a cluster, environment variables for those three clouds aren't forwarded by the server chart, which leaves your cloud's workload identity as the method on Kubernetes. On a Docker Compose install, the job is to pass every variable and file that the credential consists of through to the server.